Clusters on GKE 1.36.3-gke.1767000 or later whose sandboxes use the `v1alpha1` API have their own version-specific steps for the sandbox part of a self-hosted Claude Managed Agents upgrade. Every other Kubernetes cluster uses one command, repeated for each environment with its release name, namespace and values file. Run it only after the server chart upgraded successfully. It brings back the dispatcher, which manages sandboxes, by upgrading the sandbox chart:

```bash
helm upgrade cma kubernetes/chart --namespace cma -f cma-values.yaml --wait
```